**Q: I came across `none` as a value for `safeguards_storage` in the Anthropic PHP SDK. What is it, and when did it appear?**

`safeguards_storage` is a setting on a Workspace, and `none` is its value for zero data retention. The value was added in version 1.23.0 of the Anthropic PHP SDK, released on 2026-12-18.

If you have PHP code that reads a Workspace's `safeguards_storage` and branches on a fixed list of values written before that release, add a case for `none`. To have the value in the SDK, use version 1.23.0 or a later one.